If a Claude Enterprise organization tries to write Claude Code managed settings for an RBAC Group that does not belong to it, the beta Claude Code Managed Settings API answers with HTTP 404. The same status also appears when the `anthropic-beta: ce-claude-code-managed-settings-2026-10-06` header is missing or the organization is not enabled for the beta. For the case of a group outside the organization, the Set RBAC Group Claude Code Managed Settings endpoint puts `rbac_group_not_found` in `error.details.error_code`.